# Timeline of one matter in the ip-legal matter-workspace skill

This sequence follows a matter with the slug `zenith-dmca` through the matter-workspace skill of the ip-legal plugin, part of Anthropic's claude-for-legal repository. A slug is the short name of a matter's folder under `matters/`.

**Opening.** After intake, the matter's `history.md` is seeded. This file is an append-only event log with the newest entry at the top, and its first entry follows this template:

```markdown
## [YYYY-MM-DD] — Matter opened

Intake completed. Slug: `[slug]`. Status: active.
```

Initial context worth keeping beyond matter.md can be added beneath it. The intake captures only what the user declares. No conflicts check is run, because conflicts are the job of the practitioner or firm.

**Starting work.** The practitioner makes the matter active:

```
/ip-legal:matter-workspace switch zenith-dmca
```

The skill looks for `matters/zenith-dmca/matter.md`; had it been missing, the skill would have offered `/ip-legal:matter-workspace new <slug>`. It then edits the practice-level CLAUDE.md so the line reads `Active matter: zenith-dmca`, and displays the matter.md summary for the user to verify that this is the intended matter.

**Closing.** When the work ends, the practitioner runs:

```
/ip-legal:matter-workspace close zenith-dmca
```

The skill verifies that `matters/zenith-dmca/` exists, adds a "Closed" entry with today's date to `history.md`, and moves the folder to `matters/_archived/zenith-dmca/`. Since this was the active matter, `Active matter:` becomes `none — practice-level context only`. That last step applies only when the closed matter is the active one.

**Afterwards.** The files remain, because closing archives and does not delete. The skill does not enforce retention, and retention policy lies outside its scope.